An `anthropic_beta_bedrock_memory_store` block in the Anthropic Terraform provider declares a memory store on Amazon Bedrock, meaning a named container for agent memories. The block begins with the resource type, followed by a label that identifies it in the configuration. Inside, `name` is required and `description` is optional. The example below sets both arguments under the label `example_beta_bedrock_memory_store`.

```terraform
resource "anthropic_beta_bedrock_memory_store" "example_beta_bedrock_memory_store" {
  name        = "User Preferences"
  description = "Per-user preferences and project context."
}
```